**How to set up the prebuilt toolset in Claude Managed Agents with the web tools off**

Claude Managed Agents offers its built-in tools as one toolset, `agent_toolset_20260401`. It holds eight tools: `bash`, `read`, `write`, `edit`, `glob`, `grep`, `web_fetch` and `web_search`. You can enable them all together or control each one with `enabled: true/false`.

1. Add the toolset to the agent's `tools` array. Do not stop at `{ "type": "agent_toolset_20260401" }`, because that bare form turns on all eight tools, the two web tools included.
2. Set `auto` as the toolset's permission policy in `default_config`, the block that applies to every tool in the set.
3. Name both `web_fetch` and `web_search` in `configs`, the list of per-tool overrides, with `enabled: false`.

The result is the recommended starting configuration:

```json
{
  "tools": [
    {
      "type": "agent_toolset_20260401",
      "default_config": { "enabled": true, "permission_policy": { "type": "auto" } },
      "configs": [
        { "name": "web_fetch", "enabled": false },
        { "name": "web_search", "enabled": false }
      ]
    }
  ]
}
```

Six tools remain active here: `bash`, `read`, `write`, `edit`, `glob` and `grep`.

4. When a job does need the web, change only the entry it requires to `enabled: true`. An agent that has to find pages needs `web_search`. An agent that has to read a URL needs `web_fetch`.
5. Narrow an enabled web tool with `allowed_domains` or `blocked_domains`, the settings that restrict which sites it works with.